Analytics API keys reach two APIs: the Claude Enterprise Analytics API and the Usage and Cost Analytics API. Such a key is an Enterprise Admin API key, created in claude.ai, with the `read:analytics` scope. The scope by itself does not extend to Admin API endpoints such as those for members and invites. An Enterprise Admin API key needs other scopes before it can call those.